The control plane of a real-estate listing company's Amazon EKS cluster answers on a public IP address. Its developer doesn't want the photo-tagging agent's shell commands to be able to reach that endpoint, and begins by typing out private subnets to block as well.

With `cma-sandboxes`, Anthropic's Helm chart that runs each Claude Managed Agents (beta) session in a pod, the private ranges are already blocked. The `egress.clusterCIDRs` list is for your other addresses that sandboxes must not reach, written in CIDR form:

```yaml
platform: eks
egress:
  clusterCIDRs:
    - 203.0.113.10/32     # replace with your Kubernetes API endpoint
  cmaServer:
    public: true
```

`egress.cmaServer.public: true` states that the Claude API has a public address. In some setups `egress.clusterIsPrivate: true` takes the place of `egress.clusterCIDRs`, and the chart's install guide on GitHub says when.